**bedrock-runtime and the progress-updates beta**

bedrock-runtime on Amazon Bedrock offers Claude's quiet-agent progress updates in beta, with a specific rule for enabling them: the name `thinking-display-updates-2026-08-18` goes in the `anthropic_beta` array of the request body.

```json
"anthropic_beta": ["thinking-display-updates-2026-08-18"]
```

The same feature has beta status on the Claude API, Amazon Bedrock, Claude Platform on AWS, Microsoft Foundry, and Claude Models on Google Cloud in both its Anthropic managed and Google managed forms.